**Claude Tag API: a beta for Enterprise**

The Claude Tag API lets a program change Claude Tag, and those changes are reported as events in the Activity Feed while the organization has the Compliance API on. It is currently a beta feature. Only Claude Enterprise organizations can use it, and the value of its beta header is `experimental-claude-tag-2026-10-21`.